**New cert is being served on our Claude Enterprise MCP tunnel. How do I confirm it's really on the CA that setup added, and what if it isn't?**

Print the fingerprint of the install's certificate authority (CA). Then ask an Owner (Owner or Primary Owner) to compare it with the CA that setup added, listed under **Certificates** on the tunnel's page, which opens from **Organization settings > Tunnels** in claude.ai. A mismatch means you leave every CA unrevoked and replace the CA that setup created. A match lets you move on: wait for the rollout to complete, then test with a tool call. If the tunnel is a research preview one, this applies only to release 3.0.0 or later.